A product manager on an internal tools team has to draft a roadmap. He can't tell whether to follow what colleagues are already asking for or to bet on needs that nobody has voiced yet.

Ramp does both, according to Staff Software Engineer Austin Ray in Anthropic's "Office Hours with Boris Cherny" interview. Asked how agent automations get built organizationally, Ray said it is a mix of two things. The first he called "desire paths": people express a want for the same sort of thing, or build the same thing separately, and the platform team then says, "okay, let's make a solid thing for this." The second is vision from the platform team, which he summed up as "we're going to need this when the model gets smarter." His answer followed CTO Rahul Sengottuvelu's description of automation building at Ramp as very decentralized.